`config={"type": "self_hosted"}`, passed to `client.beta.environments.create` in the Anthropic Python SDK, produces a Claude Managed Agents environment whose tools run on your infrastructure. The new environment has an ID of the form `env_...`.

```python
client = anthropic.Anthropic()

environment = client.beta.environments.create(
    name="self-hosted", config={"type": "self_hosted"}
)
```

The `type` field is the whole config. It has no pool, capacity or networking sub-fields, since you control those on your own side.